A team keeping an EU AI Act inventory system by system can record two things for each entry: its risk tier, and its role as provider, deployer, importer, distributor, authorized rep or product manufacturer. In the AI Governance Plugin (`ai-governance-legal`) from Anthropic's claude-for-legal GitHub repository, this inventory is managed through the subcommands list, add, edit, classify and show, all belonging to the `ai-inventory` command:

```
/ai-governance-legal:ai-inventory [list | add | edit | classify | show]
```